`anthropicFamilyTier` is a setting on an `inferenceModels` entry in Claude Desktop on third-party (3P). If the organization's model IDs don't contain "opus", "sonnet", or "haiku", the administrator sets `anthropicFamilyTier` to one of those three values on the entry that should run skill scans, the checks for malicious skills and plugins. The setting reaches beyond scanning: it also makes that model stand in for its tier in tasks and Code sessions.